Does a package carry vulnerabilities or malware? Does it pose supply chain risks, how is its code quality and maintenance, and what about license compliance? These four concerns are the ones that a plugin in the Claude marketplace evaluates automatically, by its own listing's account. The plugin is the Socket MCP server, a dependency scanner built on the Model Context Protocol (MCP).